**My Shopify descriptions are already pretty good. Why doesn't the social-content-engine skill reuse them as post copy?**

Because they were written for a different place. The Shopify reference in Anthropic's social-content-engine skill (small-business plugin) holds that product descriptions suit a product page, not a social feed. Its instruction to Claude is to write the benefit line "from the description, not with it." In practice, Claude reads the description, picks out the single concrete thing worth saying, and leaves everything else behind. The description informs the post, but the post's benefit line is new and much narrower text.